**How to configure web search for a Managed Agents agent in Terraform**

These steps apply to the `anthropic_beta_agent` resource in the Anthropic Terraform provider, which is in public beta and may introduce breaking changes. All of the settings belong in the block `tools.agent_toolset_20260401.configs.web_search`, and none is required. The block accepts `allowed_domains`, `blocked_domains`, `enabled`, `permission_policy` and `user_location`.

1. **Turn the tool on or off.** Set the Boolean `enabled` to say whether web search is enabled and available to Claude. This value overrides the toolset's `default_config` setting.
2. **Pick a permission policy.** The `permission_policy` attribute controls whether web search calls are auto-approved or require confirmation. Its options are `always_allow`, `always_ask` and `auto`.
3. **Localize the results.** Use `user_location` to give an approximate user location. It has four optional string fields: `city` for a city name, `region` for a region or state name, `country` for a two-letter ISO 3166-1 code in uppercase, and `timezone` for an IANA identifier such as "America/Los_Angeles".
4. **Filter by host if needed.** The two remaining attributes, `allowed_domains` and `blocked_domains`, restrict results by domain, and only one of them can be set.

The attributes from the first three steps look like this inside the `web_search` block:

```terraform
enabled           = true
permission_policy = { always_ask = {} }
user_location = {
  country  = "US"
  timezone = "America/Los_Angeles"
}
```